A failing tool did not have to end an investigation for Outtake's Claude-based cyber investigator. In plenty of observed cases, such as a tool breaking on a network hiccup, the agent worked around the problem and still reached a successful outcome. Two reasons were given: the rest of the harness, meaning the environment of memory, tools, skills and guardrails, was strong enough, and open-ended tools like a filesystem and bash left the agent an opportunity to improvise. The account comes from Jack Hayford, who leads engineering for Outtake's agent platform and called such tools "a huge step change" for the Recon Agent.